Before bumping a pinned dependency, the maintainer of an open-source flashcard generator wants a checklist of what to search for in the codebase. The project calls Claude from Python, passes sampling settings on each request, and supports several older interpreter versions.

Version 1.0 of the Anthropic Python SDK, released August 20, 2026, required Python 3.10 or later, so the project's support for anything older ends with the upgrade. The release also removed long-deprecated surface, including:

- the legacy Text Completions API
- the `temperature`, `top_p`, and `top_k` parameters on Messages methods
- the tool runner's client-side `compaction_control`

The maintainer searches for those names, deletes the three sampling arguments from Messages calls, and rewrites any Text Completions code. That list is not exhaustive: the v1 migration guide in the `anthropic-sdk-python` GitHub repository lists every change with before-and-after snippets.